A dropped thinking block is one that the Claude API removes because it isn't preserved on that request. In prompt caching, the drop changes the cached prefix from the block's position onward for that request, which invalidates the messages cache while the tools and system caches remain valid. Thinking blocks that the receiving model can read keep the cache intact when they are passed back unchanged.